**Keeping only the summary text from Claude's reply**

When code needs just the summary, without the tags or any text ahead of it, the Claude Cookbook guide "Summarization with Claude" handles both ends of the reply. Its prompt tells Claude to put the whole summary between `<summary>` and `</summary>`. The front is cut in Python after the call, using the guide's `get_text` helper to read the response text:

```python
get_text(response).split("<summary>", 1)[-1].strip()
```

The back is cut during the call itself: `client.messages.create` is given `model="claude-sonnet-5-5"`, `max_tokens=8192`, the prompt as a single user message, and the parameter `stop_sequences=["</summary>"]`.